Two places can clear a credential-bearing link for retrieval on Claude Platform: the system prompt and the text of a user message. If an apparent password, API key or similar secret inside a URL is found in neither, Claude is unable to fetch that URL. A key seen only in an earlier search result, for instance, does not meet the condition. This behavior is part of the web fetch tool, which reads webpages and PDFs, and it lowers the chance of data exfiltration without removing it entirely.